The fire risk prompt in the Claude Academy course on Claude with Google Cloud's Vertex AI guides Claude's vision through a satellite image in five steps: residence identification, tree overhang analysis, fire risk assessment, defensible space identification, and a fire risk rating. The rating runs from 1 (Low Risk) through 2 (Moderate Risk) and 3 (High Risk) to 4 (Severe Risk), each with defined criteria. Claude is asked for one summary sentence per step and the numerical rating as its final response. Tested on a heavily tree-covered property, Claude correctly returned "3 (High Risk)".